**How to Get Started with the Pinecone Plugin in Claude Code**

These steps take a new user of the Pinecone plugin for Claude Code from having no account to making a first request against the Pinecone vector database.

1. **Get a Pinecone API key.** The plugin requires one. Anyone without an account can sign up for a free one at pinecone.io.

2. **Set the key before launching Claude Code.** The key goes in an environment variable with this exact name:

```
PINECONE_API_KEY
```

The order matters, because the variable has to be set before Claude Code is started.

3. **Run the quickstart.** A slash command is a command typed into Claude Code that begins with a forward slash. This one generates AGENTS.md files, initializes Python projects and walks you through a Python tutorial:

```
/pinecone:quickstart
```

4. **Turn to the help command if something goes wrong.** It provides setup guidance and troubleshooting:

```
/pinecone:help
```

5. **Make a request in ordinary language.** Slash commands are not the only way in, since you can also ask Claude directly. The plugin's listing gives two sample requests: "list my Pinecone indexes" and "create a new index for my embeddings model."